# Lecture notes: the Azure subscription as the unit of retention for Claude in Microsoft Foundry

**Central idea.** For calls to Claude through Microsoft Foundry, retention is set at the level of the Azure subscription. Anthropic does the configuring, one subscription at a time.

**Term.** ZDR means zero data retention. Legacy ZDR is the legacy zero data retention arrangement that Anthropic offers.

**Consequence 1: nothing is inherited.**
- A customer may also have a Claude Console organization. Its data retention settings have no effect on Foundry calls, whatever kind of ZDR it has.
- A customer may have several Azure subscriptions. ZDR on one of them does not extend to the others.

**Consequence 2: the default is off.**
- Legacy ZDR is inactive for a subscription until Anthropic has enabled it there.
- It is available on request, to eligible customers only, and subject to Anthropic's approval.
- The request can go to the Anthropic account team or to the Microsoft seller.

**Consequence 3: agents follow their resource.**
- With self-hosted Claude Managed Agents, the customer's server makes model calls.
- Those calls get Legacy ZDR coverage like any other Foundry call when Legacy ZDR is enabled on the subscription in which the Foundry resource sits.

**Illustration.** A company has subscriptions A and B, with Legacy ZDR enabled only on A. An agent server whose Foundry resource is in B gains nothing from A's arrangement.

**Finding the current state.** Questions about a given subscription's retention settings go to the same two contacts: the Anthropic account team or the Microsoft seller.